**A mentoring conversation: sorting out tool and context features for a Claude research agent**

*Junior engineer:* My TypeScript agent calls a lot of tools, and I wrote the handling loop by hand. Was there an easier way?

*Senior engineer:* Tool helpers launched in beta on September 17, 2025 for the Python and TypeScript SDKs. They simplified creating and running tools, with type-safe input validation and a tool runner that handled tools automatically during a conversation.

*Junior:* Does that also stop my conversation from filling up with old tool output?

*Senior:* A separate feature targets that. Context editing launched in beta on September 29, 2025 with strategies for managing conversation context automatically. The first release cleared older tool results and calls when the conversation approached its token limits.

*Junior:* My agent also produces thinking blocks. Were those covered from the start?

*Senior:* They came about a month later. On October 28, 2025, context editing gained thinking block clearing, identified as `clear_thinking_20251015`, which manages thinking blocks automatically.

*Junior:* And when a user returns tomorrow in a new conversation, how does Claude pick up today's findings?

*Senior:* Clearing content won't do that. You want the memory tool, which entered beta on the same day as context editing, September 29, 2025. It enabled Claude to store information and consult it across conversations. On February 17, 2026 it stopped needing a beta header.

*Junior:* So the tool runner handles the tools, context editing manages the current conversation, and the memory tool carries information between conversations.

*Senior:* Yes, those are the three roles.